**Claude Cowork across the hiring cycle: an overview**

Claude Academy has a tutorial called "Hire and onboard a new team member with Claude," which belongs to the Claude for Nonprofits in Action series. It is built on Claude Cowork and follows one hire from the moment a role is open through the new team member's first 90 days.

The person at the center is an operations manager at a nonprofit. She has an open seat for a development associate, and she works with Claude Cowork both to hire that person and to bring her on board.

The work falls into three stages.

The first comes before anyone is hired. Claude builds the hiring packet, which has three parts: the job post, an interview guide and a screening rubric.

The second begins once the operations manager has made the hire. Claude plans the new associate's first 90 days, and the plan opens with the paperwork and setup that have to be done before day one.

The third is a question from the new team member herself. The development associate asks whether she can keep a gift card that a donor gave her, and Claude answers from the handbook.

Taken together, the three stages show Claude Cowork working before the hire, right after it, and when the new associate brings a policy question.